**Prompting Claude for a high-energy script**

A video about a subject such as surfing benefits from energy, trendy language and hooks that engage viewers, balanced with insider insights. The following template asks Claude for that style, and `[TOPIC]` marks where the subject goes:

```
Write a high-energy, culturally-relevant script about [TOPIC] using trendy language and engaging hooks that balance entertainment value with insider insights.
```

A script generator that sorts topics by genre before writing could keep this as the specialized prompt for the Entertainment category in its routing workflow.